Listing the ID and name of each breakout room in a Zoom meeting means reading `boId` and `name` from the entries of `response.result.rooms`. That response arrives through a `success` callback, while failures go to an `error` callback; both are passed in an options object, the pattern used by the Zoom Web SDK's breakout room methods under `ZoomMtg.BreakoutRoom`. The method that returns the list, per the Zoom plugin for Claude's Breakout Rooms reference, is `getBreakoutRooms`.

```javascript
ZoomMtg.BreakoutRoom.getBreakoutRooms({
  success: (response) => {
    const rooms = response.result.rooms;
    rooms.forEach(room => {
      console.log(`Room ID: ${room.boId}, Name: ${room.name}`);
    });
  },
  error: (error) => console.error('Error:', error)
});
```